**If AI models keep getting better at writing production code, where does the person who built Claude Design think the important work goes?**

Earlier in the process. Nate Parrott, the Anthropic product designer behind Claude Design, argues that as models improve at building production software, what matters most becomes having good ideas, getting everyone aligned and gathering feedback while an idea is still early. His own habits reflect that view. He says he uses Claude Design every day for what he calls bread-and-butter design work, such as wireframing early ideas or generating 15 versions of a flow so that colleagues can give feedback on them.